**Output file and reply of `daily-production-report`**

The `daily-production-report` skill in Claude for Manufacturing saves the full morning report as an HTML page:

```
report-output/morning-report.html
```

It is one file, saved over the one from the last run. The reply is a short summary of about 150 words, 200 at most, and names that path. With no way to write a file, the skill prints the full page in the reply instead. A request that picks or skips sections does not count as the whole report, so those sections go into the reply in full.